**Getting back into a paid Claude plan**

Signing in with the wrong email address, or having a payment fail and trigger a downgrade, can each make a web-purchased Claude Pro, Max, or Ultra plan appear to be missing, with the account displayed as free. For the first cause, log in with any other email that might have been used to subscribe. For the second, the latest payment status and the controls for fixing card or billing details are in Settings > Billing.